**Is a catch-all stop reason case safe with structured outputs?**

*Our Python handler for the Claude Messages API covers tool calls, truncation, pauses and refusals, and everything else counts as done. We just adopted strict tools. Surely the handler still works unchanged?*

It has a gap. A default branch that treats every unlisted `stop_reason` as complete would also accept `schema_enforcement_failed`. Models later than Claude 5.5 can return that value in the rare case where a response with structured outputs or strict tool use doesn't match your schema. Give it an explicit case:

```python
match response.stop_reason:
    case "schema_enforcement_failed":
        result = None  # discard; run no tool calls
    case _:
        result = response
```

Keep your existing cases alongside the new one, with the default last.